# Troubleshooting Claude API compaction in TypeScript

**Situation.** A long-running chat built with `@anthropic-ai/sdk` is meant to use compaction, the beta feature that summarizes earlier context server-side, and you want to know whether it is wired correctly. Work through these checks.

**Is the model supported?** Availability covers Opus 4.6+, Sonnet 4.6+ and Fable / Mythos 5/5.1/5.2.

**Is the request opting in?** Three pieces go together: the beta method `client.beta.messages.create`, the flag `compact-2026-01-12` in `betas`, and the edit `compact_20260112` under `context_management.edits`. The flag uses hyphens and the edit type uses an underscore.

```typescript
const messages: Anthropic.Beta.BetaMessageParam[] = [];
messages.push({ role: "user", content: "Help me build a Python web scraper" });

const response = await client.beta.messages.create({
  betas: ["compact-2026-01-12"],
  model: "claude-opus-5-6",
  max_tokens: 16000,
  messages,
  context_management: { edits: [{ type: "compact_20260112" }] },
});
```

**No `compaction` block has appeared.** The conversation may simply be short. Summarization happens when input tokens hit the trigger, whose default is 150K.

**What does the loop save as the assistant turn?** Code often extracts the reply text for display and then stores that string as history. Doing so discards the `compaction` block, which must be passed back on subsequent requests. Keep display and storage separate:

```typescript
const reply =
  response.content.find(
    (b): b is Anthropic.Beta.BetaTextBlock => b.type === "text",
  )?.text ?? "";

// Wrong: loses the compaction block
// messages.push({ role: "assistant", content: reply });

// Right: keeps every block
messages.push({ role: "assistant", content: response.content });
```

The `reply` string goes to the user, while the full content array goes into the history sent with the next request.